Dashboards and search, in the context of forecasting questions, are handled in Claude by five tools from one listing. Four have a dashboard in their name: `list_dashboards`, `add_question_to_dashboard`, `remove_question_from_dashboard` and `search_dashboard_questions`. The fifth is called simply `search`. They are Mantic's tools, and Mantic appears in the Claude marketplace with the tagline "Explore judgemental forecasts".